Questions about an Ultipa account, its trial status, its enterprise status or the operations lock each have a matching tool that Claude can use: `get_account`, `get_trial_status`, `get_enterprise_status` and `get_operations_lock`. The four are supplied by the Ultipa MCP server (MCP means Model Context Protocol), which appears as a plugin in the Claude marketplace.